**Matching operations to the errors added on 2026-12-09 (Go SDK)**

Creating or updating a workspace gained the `baa_confirmation_required` error, updating compliance settings gained `compliance_api_in_use`, and messages gained `inference_geo_required`. Sessions received error types covering images and documents that an agent continued without, and limits on JSON values and document text received error codes of their own. Together with `media_download_failed`, `media_processing_failed` and `linked_billing_required`, these changes shipped in anthropic-sdk-go 2.20.0, the Anthropic Go SDK release of 2026-12-09.